**Decision guide: choosing a thinking setting to show Claude's progress updates**

Progress updates (beta) are the short notes that supported Claude models, for example Claude Opus 5.6 and Claude Fable 5.2, write as `thinking` blocks before tool calls. The thinking configuration of a Claude API request decides what text those blocks return.

**You want to show the notes and keep reasoning hidden.** Choose `display: "updates"` and send the `thinking-display-updates-2026-08-18` beta. The rule for your code is then simple: a `thinking` block with text is a progress update. Leave the beta out and the request fails with a 400 `invalid_request_error`, just as an unknown `display` value would.

**You run Claude Sonnet 5.5 and don't need reasoning blocks.** Set the thinking `type` to `"between_tools"`. The same rule applies, no beta header is required, and the response contains no reasoning blocks.

**You show reasoning and notes together.** `display: "summarized"` fills updates with text, but gives you no marker that separates an update from a reasoning block. Avoid it if the two need different treatment.

**You want short labels.** Under `display: "titles"`, an update block holds one thinking title at most.

**You show nothing.** Leave `display` unset. The default on models that support progress updates is `"omitted"`, which returns the blocks empty.

Whichever value you pick, handle blank blocks. An update can come back empty under any `display` value, and the interface should render nothing for it.